In one sample Messages API call, `claude-opus-5-6` read a PDF and answered a question about its key findings, consuming 45000 input tokens and 300 output tokens. An application that logs such numbers reads them from the response, which reports them like this:

```json
"usage": {
  "input_tokens": 45000,
  "output_tokens": 300
}
```

An application that displays Claude's analysis of the PDF looks for blocks with `"type": "text"`, which arrive in the response's `content` field. Token consumption, by contrast, is always a matter for the `usage` field.